Placement of the Claude sign-in button follows one instruction: put it next to the other sign-in options that the application offers. The button belongs to Claude Platform OAuth, a beta whose behavior can change and which might not be suitable for production use, and it is how a user begins signing in with Claude. If an application already presents a group of ways to sign in, a button reading "Continue with Claude" or another permitted phrase joins that group.